**What is Claude Mythos 5.2, and can anyone with an API key use it?**

Access is restricted. Claude Mythos 5.2 is the counterpart to Claude Fable 5.2, with the same capabilities, and it is available only to organizations verified through Anthropic's verification programs. The [Cyber Verification Program](https://support.claude.com/en/articles/14604842) is one of those programs.

If you run Claude Mythos 5.1 today, confirm that your organization has access to Claude Mythos 5.2 before you touch the model ID. After confirming, update the name, shown here in Python:

```python
model = "claude-mythos-5-1"  # Before
model = "claude-mythos-5-2"  # After
```